How often a phase is written out in a differentiated science plan depends on whether students work together or independently. Investigation and the explanation/CER task (CER meaning claim, evidence, reasoning) are independent work, so the Below, At and Above tiers appear there in stacked labeled blocks. Launch Phenomenon, Sensemaking Discussion and Synthesis involve the whole class and appear a single time. The result is one phase-ordered document that can replace the teacher's original lesson or sit next to it, as Rule R1 of the `k12-lesson-differentiation` skill's science reference in anthropics/k12-teacher-skills specifies.